**Is it a bug when Claude Fable 5.1 ends a turn with "Shall I apply this?" for something I already asked for?**

It's a known behavior, and whether it hurts depends on who is there to answer. Without a nudge, Claude Fable 5.1 sometimes describes its next move ("Next, I'll …") or asks permission for a step the request already covered. In pair programming and other human-in-the-loop work, where a person follows along, typing "continue" or "go ahead" resolves it, and the pause suits that style. On complex asynchronous workloads, such as a queued job that nobody monitors, the same pause leaves the model's long-horizon capability partly unused. For those workloads, add system prompt text that nudges the model to complete the work before it ends its turn.